On the Claude Messages API (`POST /v1/messages`), `schema_compilation_rate_limit_exceeded` is an `error.details.error_code` value paired with HTTP status 429. It means that the request's JSON schemas can't be compiled now. The usual cause is that the organization has reached its schema compilation limit. Retry the request after the time given in the `retry-after` header.